Reviewing why a pottery studio's class-signup bot never gets cheaper, a developer spots three moving parts in the Python code that builds the system prompt: a `uuid4()` debug tag, a price table from unsorted `json.dumps`, and today's remaining seats.

Each is a silent invalidator for Claude API prompt caching, meaning content that changes the prefix bytes so that stored entries stop matching. Three remedies exist, and each part here calls for a different one.

1. Delete it if it is not load-bearing. Claude does nothing with the debug tag, so it goes.
2. Make it deterministic. The prices are stable, so `json.dumps(prices, sort_keys=True)` gives identical bytes each time.
3. Move it after the last breakpoint. Seat counts matter and really do change, so they go into the latest user message, past the final `cache_control` marker.

What stays ahead of the marker is then identical on every request.